One question was enough to end a costly weekly review in which a roomful of people looked up from their laptops only to deliver their own status and then went back down. The question was: "Why are we having this meeting again? It seems like an expensive use of our time." Once it was asked, everybody saw that the review was unnecessary, so it was canceled. The person who asked was Fiona Fung, who recounted the episode from a team she was once on during her Code w/ Claude SF 2026 talk on running an AI-native engineering org.